`level <= Conn_Quality_Bad` is the test for poor quality in the Zoom plugin's service quality example for the Meeting SDK for Windows. It runs inside `onUserNetworkStatusChanged`, the callback that reports quality for all users, where `level` is the `ConnectionQuality` value passed in. When the test is true, the example prints a warning that includes `typeStr`, a label of "Audio", "Video", "Share" or "Unknown" chosen from the component type.

```cpp
// Alert user if quality is poor
if (level <= Conn_Quality_Bad) {
    std::cout << "[WARNING] Poor " << typeStr << " quality detected!" << std::endl;
}
```